It is an hour before a hackathon demo, and Kenji's team has almost nothing left to spend on Claude API calls. Kenji worries that a payment made now will take a day to clear.

Buying prepaid usage credits in the Claude Console solves this, because purchased credits are available immediately. The purchase needs a user with an Admin or Billing role, so a teammate who holds one of those roles does it:

1. Log in to the Claude Console.
2. Open the Billing page at platform.claude.com/spending/billing.
3. Click "Buy credits."
4. Enter the amount of credits to purchase and confirm.

The same Billing page shows the organization's available balance and credit usage. The team should choose the amount with care, since credit purchases are non-refundable and the credits expire one year from the purchase date.